QA at a concert-ticketing company signs off on its seat-finder chat with a smoke test: alter an early message, replay the conversation to Claude Opus 5.5, confirm a 200. The test passes, and the report reads "history edits tolerated."

That conclusion overreaches. Preserved thinking's prefix check asks whether the conversation before a replayed `thinking` block is unchanged, and the test left `prefix_mismatch_behavior` unset. Except on Claude Opus 5.6, Claude Sonnet 5.6, Claude Fable 5.2, Claude Mythos 5.2 and Claude Mythos 5.1, such a request might or might not get the 400. One result promises nothing about later requests, including those moved to a new organization or cloud account, so a harness with unnoticed edits can begin returning 400s.

The dependable outcomes are to fix the edits or to set the field explicitly, then monitor the entries or the 400s.